Partway through a long Claude Code session on Opus 5.5, a backend engineer named Ilse feels that the replies have changed character. She didn't pick a different model, so she wants to know whether Claude Code did.

Automatic model fallback is one possible cause. On Fable models, Opus 5.5, Sonnet 5.5, and Opus 5, this feature moves the session to the flagged category's fallback model. It does so only when that category has a fallback model.

The move is not hidden, and Ilse has two ways to confirm it. She can scroll through the transcript, where a notice appears for the switch. She can also run `/model`, which shows the model the session is now on. This differs from a configured `--fallback-model`, which takes over after an availability error for a single turn and shows only as a transcript notice.